**Can I roll back to a version that predates scanning?**

*We enabled content scanning for Claude Enterprise plugins last month. The version I want to restore shows `content_scan: null`. I figure that counts as unverified and gets rejected.*

It is allowed. In the Plugins API, `null` means the version was never scanned, for example because it was stored before scanning was turned on. The scan does not withhold such a version from members, and a request to make it the served version is permitted.

Scanning itself is an organization setting in claude.ai. While it is on, newly stored versions are scanned, though claude.ai exempts some. It is not offered to organizations that use customer-managed encryption keys or zero data retention. Remember that choosing the old version pins the plugin permanently.